A Python service on Cloud Run can send Claude API messages using the identity of its attached Google service account. With Workload Identity Federation configured, the request is an ordinary `messages.create` call, and the setup happens when the Anthropic SDK client is built. Its `credentials` argument receives a token-fetching function and IDs read from environment variables, wrapped in `WorkloadIdentityCredentials`.

```python
import os
import anthropic
import google.auth.transport.requests
import google.oauth2.id_token
from anthropic import WorkloadIdentityCredentials

AUDIENCE = "https://api.anthropic.com"


def fetch_google_identity_token() -> str:
    request = google.auth.transport.requests.Request()
    return google.oauth2.id_token.fetch_id_token(request, AUDIENCE)


client = anthropic.Anthropic(
    credentials=WorkloadIdentityCredentials(
        identity_token_provider=fetch_google_identity_token,
        federation_rule_id=os.environ["ANTHROPIC_FEDERATION_RULE_ID"],
        organization_id=os.environ["ANTHROPIC_ORGANIZATION_ID"],
        service_account_id=os.environ["ANTHROPIC_SERVICE_ACCOUNT_ID"],
        workspace_id=os.environ.get("ANTHROPIC_WORKSPACE_ID"),
    ),
)

message = client.messages.create(
    model="claude-opus-5-6",
    max_tokens=1024,
    messages=[{"role": "user", "content": "Hello from Cloud Run"}],
)
print(next(block.text for block in message.content if block.type == "text"))
```